The `mount_path` field on a session's memory store resource gives the full path of that store's local directory in a self-hosted Claude Managed Agents sandbox (beta). Java and PHP spell the field `mountPath`, while C# and Go spell it `MountPath`. Each memory store attached to the session gets its own local copy in a separate directory that follows the pattern `/mnt/memory/<store>/`. An example value returned by the API is `/mnt/memory/user-preferences/`.